`audience` is a string matcher in the `match` block of a Workload Identity Federation rule on Claude Platform. It requires the incoming JWT's `aud` claim to contain the configured string exactly. When `aud` is an array, the check is satisfied if any element matches exactly. Anthropic rejects a `match` block that has `audience` as its only matcher, so it is paired with `subject_prefix`, `claims` or `condition`.